Devon has left a law firm to supervise a legal clinic. His new work is on a different side of disputes, and his sense of which incoming letters are urgent has shifted. Which settings in Anthropic's litigation-legal plugin (claude-for-legal repository) describe those things?

Three groups of the practice profile do:

- **Practice role** is in-house counsel, outside counsel, solo or clinic.
- **Side** is plaintiff, defense or mixed. It also holds posture nuances such as class action defense, regulatory enforcement defense or commercial plaintiff.
- **Risk calibration** defines what counts as high, medium or low risk on an inbound demand, a subpoena or a new matter, along with escalation triggers.

Devon would run `/litigation-legal:customize`, pick practice role and set it to clinic. The skill handles one change at a time, so side and risk calibration follow as separate adjustments.